**Oops: my Set Up Slack Channel call had fine instructions but a model we can't use. Do I now have a half-configured channel, or nothing at all?**

You have a channel with none of the settings from that request. When the Claude Tag API refuses any value in the `settings` object, it stores no setting from the request, so the valid instructions were discarded along with the model. The setup itself isn't rolled back: a channel that the request set up stays set up.

To recover, choose a model that your organization can use with Claude Tag and send the complete set again, instructions included, through Update Slack Channel. The all-or-nothing rule also covers channel and workspace updates. The API is in beta and restricted to Claude Enterprise organizations.